**Worked Example: Reading the Numbers in Anthropic's Salesforce Case Study**

Anthropic's case study of Salesforce, originally published Oct 26 2026, leads with several headline figures. Each one measures something different, and working through them shows what each covers.

**Step 1: the 18x figure.** A Salesforce product team estimated that migrating 33 API endpoints would take 231 person-days. With a Claude-based rule framework it took 13 days. Dividing 231 by 13 gives about 17.8, which matches the study's description of the migration as 18x faster. The comparison covers one team's project, and its baseline is that team's estimate.

**Step 2: 79% and 151%.** These are separate measures. With Claude Code as the primary AI agent across Salesforce engineering, pull requests merged per developer went up 79% over the preceding year. The study says this lifted effective output per developer by 151% year over year.

**Step 3: the 5% decline.** This is the quality measure. Incidents dropped 5% even while the volume of pull requests grew, which the study presents as quality rising alongside productivity.

**Step 4: 2x and 8.1 million hours.** These belong to Slackbot, the Claude-powered AI assistant built into Slack, and not to the engineering results. The study reported that 99% of Salesforce employees used Slackbot and that it was driving an estimated 8.1 million hours of annualized productivity gains. That amount was up more than 2x quarter over quarter.